Losing a tool's picture doesn't end a Claude Messages API response. Generation goes on, and the spot that would have held the image holds a notice instead, visible to the model as well as to the calling application. Since the notice's phrasing is not fixed, a program should decide how to handle each piece of content by its `type` value, not by its words. That notice is an ordinary `text` block, inserted by the MCP connector (beta) when it leaves out an image from a Model Context Protocol (MCP) tool.